`audiences` is a required field of each `auth.issuers` entry, the single sign-on configuration of a self-hosted Claude Managed Agents server. It lists the values that a token's `aud` claim can carry. Adding an application's client ID makes the server accept the tokens which that application already holds. Do this only if the application's tokens go nowhere else, because the server accepts them from anyone who holds one.